**Personal Finance and scheduled tasks in Claude**

Personal Finance in Claude works with accounts that you link. Those linked accounts are off limits to scheduled tasks, the paid-plan feature (Pro, Max, Ultra, Team, and Enterprise) that has Claude run work on a schedule or on demand. A scheduled task can use connected tools, skills, and installed plugins, but it cannot use your Personal Finance accounts. The support article "Use Personal Finance in Claude" at https://support.claude.com/en/articles/18185620-use-personal-finance-with-claude gives the details.